A parser written for items in the `data` list of a Claude workspace's rate limits listing can also read the reply to an update, because both use the same shape. The reply is that one entry: it names the workspace in `workspace_id`, the group in `rate_limit_id` and `group`, the covered models in `models`, and the workspace's overrides in `limits`. Its `type` field reads `workspace_rate_limit`. The update call is part of the Rate Limits API in the Admin API, and Claude Platform on AWS does not include it.